**Q: I'm new to Claude Code and signed in with my account. What is Claude supposed to do with my email address? Could it drop it into some signup form or outside service while it works?**

Claude Code 2.1.234 (August 17, 2026) added an instruction on exactly this point. From that release, Claude was told to use your account email only to identify you, and not to send it to unrelated services. The one exception is your own request: if you ask Claude to send the address somewhere, the instruction doesn't stand in the way. The change took the form of guidance given to Claude about how to treat the address. Run `claude --version` to confirm that you are on 2.1.234 or newer.